A pottery studio's kiln-schedule planner is getting a fixed reasoning allowance on Claude Opus 4.5. The developer's task list has four research items: the format in which the reasoning arrives, how it is summarized, how it is signed, and how it is charged. The assumption is that this mode has its own rules for each.

It doesn't. Extended thinking, enabled on the Messages API with `thinking.type: "enabled"` and `budget_tokens`, is a special case of Claude's thinking feature for earlier models. Its thinking blocks, summaries, signatures and billing work as they do for all thinking, so the general thinking rules answer all four items. The distinguishing part is the token budget set on each request.

The feature is deprecated, and Claude 4.7 and later models reject requests that use it with a 400 error.